Ask Vazen is a plugin listed in the Claude marketplace, at claude.com/marketplace/plugins/ask-vazen. Its listing describes it as "Conversational analytics on your Vazen retail data: shelf, sales and shopper data." The data it works on is the user's own Vazen retail data, and the listing names three kinds: shelf data, sales data and shopper data. An Add to Claude link on the listing page is offered for adding the plugin.